**Does Claude Code still retry by itself when `max_tokens` is too high for the model? I read somewhere that this was removed.**

You read about a change that lasted one version. Claude Code 2.1.329 removed the automatic retry that happens when `max_tokens` exceeds the limit of a model or a gateway. The next release, 2.1.330, reverted that removal, which put the retry back. So the answer depends on your version: 2.1.329 is the release that dropped the retry, and 2.1.330 restored it. The retry applies to both kinds of limit, one set by the model and one set by a gateway.